**How the `pending` invite status affects seat counts**

`pending` describes a Claude Enterprise invite that has been sent and not yet accepted. Whether it costs a seat depends on the plan. On a plan with a finite seat pool, each `pending` invite holds one seat, which is freed when the invite is withdrawn or expires. On a plan without a seat pool, invites consume nothing at all.